**New to this API. To get the second batch of Claude Tag Slack channels, do I send `page=2`?**

No, `page` is not a page number. On the beta List Slack Channels endpoint of the Claude API (`GET /v1/organizations/claude_tag/slack_channels`), it is an opaque cursor: a string you copy unchanged from the `next_page` field of the previous response. Keep repeating that until `next_page` is null, which marks the last page.

One rule matters while you loop. A cursor resumes only a request that has the same `include_inherited` value, the flag that chooses between inherited and channel-stored settings. If you started with `include_inherited=true`, send it on every following page, and start a fresh listing if you want to switch.